**Q: My loop right now is to call the Claude API, save the HTML, open it in a browser, tweak the prompt and go again. It's slow when all I want is to explore how a screen could look. Does Anthropic have anything more hands-on?**

Yes, Claude Design. It is meant for frontend design work that happens outside the Claude API. You get a canvas and design tools, and Claude generates designs and iterates on them with you interactively. That fits the exploratory stage you describe. The getting-started article is at https://support.claude.com/en/articles/14604416-get-started-with-claude-design.

When your own application has to generate front ends through the API, design guidance goes in the system prompt instead. Anthropic publishes a sample snippet for that, wrapped in `<frontend_aesthetics>` tags.